Local commits that haven't been pushed are missing from a Claude Code cloud session when its VM clones from GitHub, since the clone takes the current directory's GitHub remote at the branch you have checked out. Pushing first avoids the gap, though cases where Claude Code uploads the local repository as a bundle work differently. This is how `claude --cloud` obtains the code. The command handles one repository at a time, and you can keep working on your machine while the cloud runs the task.